A fund administration manager wants a ready-made base for using Claude in her team's work, but her firm has its own way of doing things. She asks whether anything published can be changed to fit.

Anthropic publishes open-source plugins, which its guide "The AI investment firm" groups into three areas. The financial services plugins cover equity research, financial analysis, private equity, and fund administration. Other plugins serve legal and finance teams, and code modernization is the third area. The guide describes each plugin as a starting point that the firm can adapt to its house methods. She can begin with Anthropic's plugin coverage for fund administration and adapt it to her firm's methods, while the firm's legal team or its engineers can do the same in their own areas.